Delete first and create second, and an integration with the Claude Compliance API is left without a working credential in between, since removing a key takes effect on the next request with no grace period. This holds for Compliance Access Keys and Console Admin API keys alike. Reversing the order avoids the gap: issue a new key with identical scopes, switch the integration over, confirm that its requests go through, and only then remove the old key. That sequence is rotation without an outage.